For creating, testing and managing monitoring checks with an AI coding agent, the Claude marketplace lists a plugin that supplies skills for that work. The plugin is named Checkly, and what it provides are Checkly skills. Its page is found among the marketplace's plugins, at the address claude.com/marketplace/plugins/checkly.